The Ideal Customer Profile method in the lead-finder skill of Anthropic's Small Business plugin has five steps for describing a business's best customers. First, pull every customer with revenue attached. Second, rank those customers by value, not by revenue alone. Third, split out the top and bottom quartiles, meaning the top and bottom 25%. Fourth, find what separates those two groups. Fifth, state the resulting profile in the owner's language.